**I assumed the credential's ID alone is enough for the `anthropic_beta_vault_credential` data source. Is that right?**

No. In the Anthropic Terraform provider (public beta), the `anthropic_beta_vault_credential` data source has two required arguments, and both are Strings. `credential_id` is the unique identifier of the credential you want to retrieve, and `vault_id` identifies the vault that contains it. You need to set both:

```hcl
data "anthropic_beta_vault_credential" "example" {
  vault_id      = "<vault id>"
  credential_id = "<credential id>"
}
```

The values in angle brackets are placeholders for your own identifiers. The only other argument that the data source accepts, `betas`, is optional.